Anthropic's text watermark works with Claude API integrations as they already are: requests need no changes for it, and neither does the code that handles responses. One situation calls for care. If an application relies on the watermark, which supported Claude models' text carries, and also sets `temperature`, `top_p`, or `top_k` to a non-default value on Claude Opus 4.6, Claude Sonnet 4.6, Claude Opus 4.5, Claude Sonnet 4.5, Claude Haiku 4.5, or Claude Opus 3 (model access on request), the output might not carry it.